**Claude's classifiers under legacy ZDR**

Claude's classifiers are Anthropic's real-time safeguards, which screen individual requests to assess whether they might cause harm. They are the protection for customers who rely on legacy zero data retention (ZDR). In its November 23, 2026 announcement of Enterprise Frontier Safeguards (EFS), Anthropic noted a limit of judging requests one at a time: sophisticated attacks generally occur across multiple queries, and any single request might look harmless in isolation.